Each `api_keys` entry in the Compliance API's effective organization settings response describes one Compliance Access Key. It carries `type` (`compliance_api_key`), `id`, `name`, `scopes`, `is_active`, `created_at`, `expires_at` and `created_by_id`, which is the creating user's ID or `null`. The key's secret value is never returned.

```json
{
  "type": "compliance_api_key",
  "id": "apikey_01Hx7k2mP9nQ4rS6tU8vW0xY",
  "name": "Compliance Export Key",
  "scopes": ["read:compliance_activities", "read:compliance_org_data"],
  "is_active": true,
  "created_at": "2026-03-14T09:30:00Z",
  "created_by_id": "user_01Jz3a4bC5dE6fG7hI8jK9lM",
  "expires_at": null
}
```